**Which credential paths sandboxed commands cannot read**

A sandboxed shell command in Claude Code can read `known_hosts`, `allowed_signers`, and as many as 100 `*.pub` files in `~/.ssh`, but the rest of that SSH folder is hidden. Also hidden are `~/.aws` (AWS), `~/.config/gcloud` (Google Cloud), `~/.azure` (Azure), `~/.okta` (Okta), `~/.vault-token` (Vault), `~/.gnupg` (GnuPG), Terraform's `~/.terraformrc` and `~/.terraform.d/credentials.tfrc.json`, and the sign-in token files of Claude Code itself. Together these form the Bash sandbox's default hidden-credentials list, which applies on macOS, Linux, and WSL2 from v2.1.341. Some Claude Desktop sessions do not hide them.